Amateur astronomers plan their nights with an assistant that answers simple questions on Claude Haiku 5.5 and passes hard ones to Opus 5.5 in the same chat. The developer resends the history untouched and assumes that this settles whether the earlier reasoning carries over.

It settles only one of two questions on the Claude API. A `thinking` block's `signature` records the conversation that produced the block, and it also records the model that produced it. Preserved thinking, active on both models, matches the conversation: the `system` prompt, the `tools` and the earlier messages. A separate model check decides whether the current model can read the block at all.

When debugging a handoff, the developer should treat the two checks independently. An unchanged history passes the conversation match, but the model check is what determines whether Opus 5.5 can read a block from Claude Haiku 5.5.